A bicycle shop's diagnostic helper is pinned to a Claude model from before adaptive thinking, and the developer wants it to reason before blaming a derailleur. A first draft allows 500 tokens for reasoning; a second sets the allowance equal to the response limit. Both break the rules. On older models, the Claude API enables extended thinking with `thinking: {type: "enabled", budget_tokens: N}`, where N is at least 1024 and less than `max_tokens`. A valid TypeScript call:

```typescript
const response = await client.messages.create({
  model: MODEL_ID, // an older model
  max_tokens: 16000,
  thinking: { type: "enabled", budget_tokens: 4000 },
  messages: [{ role: "user", content: "Chain skips under load. Why?" }],
});
```

This form does not carry forward. It is deprecated on Opus 4.6 and Sonnet 4.6, and returns a 400 on Fable / Mythos 5/5.1/5.2, Opus 4.7+, Sonnet 5+ and Claude Haiku 5.5.